**Claude Code is visibly going off in the wrong direction. Do I have to wait for it to finish, then undo everything by hand?**

No to both. Press Escape and Claude stops immediately, so you don't keep spending tokens on a path you won't use.

To back out of what has already happened, run `/rewind` or double-tap Escape. Either one restores your conversation and your code to a previous checkpoint. Correcting course early like this is one of the habits that avoids wasted tokens on longer or more complex Claude Code tasks.